**First step when a workshop agent breaks**

When an agent in anthropics/agent-sdk-workshop fails and the cause is unclear, most common problems can be detected automatically instead of being hunted down by hand. A participant in this Python workshop for the Claude Agent SDK may also want proof that the API key is in place after editing `.env`. One command covers both needs and should come first: `./workshop check`. It catches most common issues rather than all of them, so some errors still need individual attention.